Bird-watchers using a sighting-journal assistant upload photos into the same folder where Claude keeps its notes, and one regional checklist has grown very long. The developer's handler treats every file as short text and breaks on both.

A handler for the memory tool on the Claude API should plan for three things in the `view` command. First, the tool description given to Claude says that `view` displays `.jpg`, `.jpeg` and `.png` files, so calls on image paths are to be expected. Second, that description says the text view is truncated once a file exceeds 16,000 characters, so follow-up calls with a line range are likely:

```json
{"command": "view", "path": "/memories/checklist.txt", "view_range": [300, -1]}
```

Third, a separate ceiling is counted in lines. A file with more than 999,999 lines should get the error `File {path} exceeds maximum line limit of 999,999 lines.`